Kenji administers his company's Slack workspace and has been asked whether Claude's spending there comes from people asking questions or from Claude acting by itself. The legacy Claude Enterprise cost report, `GET /v1/organizations/analytics/cost_report`, splits Claude Tag (Claude in Slack) spend when he adds `group_by[]=claude_tag_category`. Without that grouping, the `claude_tag_category` field is not populated.

The values are `engaged` (a person addressed Claude in a channel or thread), `proactive` (Claude responded without being addressed), `scheduled` (a scheduled routine ran), `monitoring` (Claude watching a channel it was asked to monitor) and `dm` (direct messages with Claude). Usage that is not Claude Tag has a null category. New categories may be added over time, so his script should tolerate unfamiliar values.

He needs a Claude Enterprise plan and a key with the `read:analytics` scope. New integrations use `GET /v1/organizations/analytics/cost`.